`.claude/settings.json` is the file in the target repo that denies banned commands during a Claude Code Migration Kit run. The kit's translation kickoff prompt tells Claude to verify it before any fan-out to agents, and never to install or overwrite it. Installation is the human's act, because the prompt calls it "the moment I decide the referee price". If the file is missing, Claude must stop and wait, and either tell the human to install `templates/settings.json` or record the human's explicit waiver in the deviation log.